If sessions or organic clicks have fallen and a user wants to know which channel, source or landing page is responsible, the command to run in Claude is `/find-traffic-drop`. To see the performance score and Core Web Vitals that PageSpeed Insights gives the site's top landing pages, the command is `/page-speed-check`. Both come with the Windsor.ai for Web Analytics marketplace plugin.